**Since it's a Chrome extension, I figure it runs on any Chromium browser and can open files on my hard drive. Right?**

Neither was the case as of August 12, 2026, when Anthropic announced that the Claude in Chrome side panel had become a Claude Cowork session. At that date the extension did not yet run on other Chromium browsers, and it did not yet run on mobile. Working with files on your computer, or with other applications, still required the Claude desktop app. Because a Cowork session lives with your account, you can begin a task in the Chrome side panel and then continue it in the desktop app when local files are needed.